The User profiles page in the Claude Console, at https://platform.claude.com/user-profiles, is where an Organization Admin marks a customer for Enterprise Frontier Safeguards (EFS). The admin either follows **Add user profile** or opens an existing user profile and turns on **EFS eligible**. The **Eligibility list version** control has the newest version of Anthropic's eligibility list preselected, so an admin who matched the customer against an older version selects that version by hand.